`slack_workspace_id` belongs to the read-only attributes of the `anthropic_beta_claude_tag_bundle_target` data source in the Anthropic Terraform provider (`anthropics/anthropic`). It is a String holding the identifier of the Slack workspace the Bundle is attached to, and it starts with `slws_`. The data source as a whole represents one Bundle attached to one Slack channel or one Slack workspace.

```hcl
data.anthropic_beta_claude_tag_bundle_target.example.slack_workspace_id # "slws_..."
```